The Employment Legal plugin for Claude includes six skills named `cold-start-interview`, `customize`, `expansion-kickoff`, `expansion-update`, `handbook-updates` and `hiring-review`. Its marketplace listing also shows `leave-tracker`, which is described as a weekly agent that monitors open employee leaves. Between them, these components cover setup, profile changes, international expansion, handbook edits, offer letter review and leave deadlines.